A photographer notices a monthly Claude charge on her card but cannot remember which email she signed up with, so she cannot log in to cancel. For paid Claude subscribers who have trouble accessing their account, Anthropic's support team can help locate login information, process a subscription cancellation, and check whether a refund is possible under its eligibility rules. She reaches the team by clicking the message icon in the lower right corner of the Help Center, starting a conversation and choosing "I can't login." To help with any of these tasks, the team needs to validate details about her account and about the payment method used, so she should have that information ready.